**Is `pip` or `git` available inside the stock `cma-sandboxes` pod, or can the agent just fetch them at runtime?**

The answer is no to both. In Claude Managed Agents (beta), `cma-sandboxes` is Anthropic's Helm chart that gives each session its own pod on your Kubernetes cluster. The sandbox image published with it is built on Alpine Linux and ships `bash`, `curl`, `jq`, and the `ant` CLI. Tools such as Python and Git have to be added by building your own images.

Installing them mid-session isn't an option either. The chart mounts the root filesystem read-only and runs the image as a non-root user, which means an agent can't install packages during a session.